# Worked example: finishing a weekly status report in Claude Docs

Priya asks Claude to draft a long status report in Claude Docs from her notes and several files, with a chart built from Google Sheets, one of her connected apps. Claude Docs counts toward her plan's usage limits like her other work with Claude, and drafting a long doc from several sources uses more of the limit than a typical message does.

Two days later the spreadsheet has new numbers, but the chart still shows the old ones. Charts and diagrams in Claude Docs don't update automatically, so she asks Claude to pull the latest data from the connected app.

Next she leaves a note for a teammate without touching the mouse. She selects a sentence and presses Cmd+Option+M on her Mac (Ctrl+Alt+M on Windows), which opens the "Add a comment" box. She types @ to mention her teammate and uses Shift+Return to start a second line. Claude is available in this doc, so a "Send to Claude" checkbox appears ahead of the send button, selected because she hasn't changed it yet. She clears it, and it will stay cleared in this doc until she changes it again. Return posts the comment and moves focus onto it. Pressing Escape instead would have discarded the draft and sent her back to the text with the sentence still selected.

Her manager wants a file, so Priya clicks "Export" and picks PDF (.pdf). The other choices are Word (.docx), Markdown (.md), and Google Docs, with HTML and plain text under "More formats." For Monday's meeting, she asks Claude to turn the doc into a presentation with Claude Slides.